**Q: In best-effort mode, will a bad fallback credit token throw an error I can catch?**

It won't. A best-effort retry succeeds when its token fails, and it is billed at the normal price. Fallback credit is the Claude Platform beta (header `fallback-credit-2026-07-01`) in which a token from a refused request gets cached tokens billed at the cache read price on the retry model. In best-effort retries, losing that discount produces an ordinary successful response, so exception handling won't reveal it.

To learn why a token failed, log this field from the response:

```
usage.fallback_credit.status.reason
```

Catching the cause early matters for spend, since a retry served at the normal price is never credited afterward.